# Annotated listing: a strict tool request in Python, line by line

The listing below uses Anthropic's Python SDK to call claude-opus-5-6 with one strict tool, that is, a tool whose inputs must follow its JSON Schema. Numbered comments match the notes underneath.

```python
client = anthropic.Anthropic()

response = client.messages.create(
    model="claude-opus-5-6",
    max_tokens=1024,
    messages=[{"role": "user", "content": "What's the weather like in San Francisco?"}],
    tools=[  # (1)
        {
            "name": "get_weather",  # (2)
            "description": "Get the current weather in a given location",
            "strict": True,  # (3)
            "input_schema": {  # (4)
                "type": "object",
                "properties": {
                    "location": {"type": "string"},
                    "unit": {"type": "string", "enum": ["celsius", "fahrenheit"]},
                },
                "required": ["location"],  # (5)
                "additionalProperties": False,
            },
        }
    ],
)
print(response.content)  # (6)
```

1. Tool definitions travel in the `tools` list of `client.messages.create(...)`.
2. When the stop reason is `tool_use`, the `name` that comes back is always valid, drawn from the provided tools or from server tools. This request provides only `get_weather`.
3. The flag that enables strict tool use sits at the same level as `name`, `description` and `input_schema`.
4. The schema describes an object with two string properties, and `unit` is limited to `celsius` or `fahrenheit`. With a `tool_use` stop reason, the tool `input` strictly follows this schema.
5. Only `location` is mandatory, which leaves `unit` optional even though the tool is strict.
6. The content includes a `tool_use` block, and its validated arguments are found at `response.content[x].input`. For this question the input is `{"location": "San Francisco, CA"}`, which carries no `unit`.